The Transports Working Group (WG) of the Model Context Protocol (MCP) cannot change the specification on its own. An additive spec change needs WG consensus first and then Core Maintainer approval. A breaking or fundamental spec change follows the same path and adds wider review. Expanding the group's scope requires Core Maintainer approval as well.